**I had the impression that the Tactiq plugin for Claude only passes along raw transcripts. Is that all it offers?**

No, transcripts are one of four things its listing names. The tagline on Tactiq's page in the Claude marketplace reads: "Your meetings in Claude: transcripts, summaries, quotes and decisions, with sources." By that description, the Tactiq plugin brings summaries, quotes and decisions from a user's meetings into Claude alongside the transcripts, and it says these come with sources. The meetings in question are those from Google Meet, Zoom and Microsoft Teams.